For a logged activity to appear on both a contact's timeline and a deal's timeline in HubSpot, a contact created mid-logging is linked to the deal within that same operation. One limit applies in an activity-logging flow: someone who was not a participant in the email thread or meeting must not be linked to the deal. Each activity also needs the deal plus one or more contacts attached. Anthropic's Small Business plugin sets these requirements as the association rules of `crm-autopilot`.